**Our plugin marketplace is on GitHub Enterprise Server. What do developers need before they can add it in Claude Code?**

Each developer needs git access to your GitHub Enterprise Server (GHES) host from their own machine, along with `git` itself. Claude Code performs the clone locally, without interactive prompts, using only credentials that machine already has, so a developer whose machine can't reach or authenticate to the host can't add the marketplace. Give them the complete repository URL for `/plugin marketplace add` as well. The short `owner/repo` form always refers to github.com, so it would never resolve to your GHES instance.